**`auto` plus a `user` message: steering without forcing**

`auto` is the default `tool_choice` value in the Claude API and is accepted by models that lack forced tool use. To point such a model at one particular tool, pair `auto` with a request for that tool written in a `user` message:

```json
{
  "tool_choice": {"type": "auto"},
  "messages": [{"role": "user", "content": "Use the lookup_order tool for order 4412."}]
}
```

Here `lookup_order` stands for a tool that the application defines. Asking isn't forcing, so the application checks that Claude really made the call.